Eight items sit on a florist's June marketing plan: six social posts and two emails. He wants to see at a glance which ones will come with artwork.

In the canva-creator skill, part of Anthropic's small-business plugin, the gotchas file's good example for a mixed calendar handles this with a Path column that tags every row:

```
Stage 1: Calendar built with Path column.
  - 6 rows tagged Canva (social)
  - 2 rows tagged Text-only (no Canva)
Stage 2: Generates exactly 6 Canva designs. Email rows are not passed
         to any Canva endpoint.
```

Only the social rows get designs. The file's bad example generates six social designs plus two email designs, and the email designs ship with placeholder service tiles. That placeholder problem in Canva's email-template autofill is why the florist's two email rows never reach Canva.